Kenji's bot fails to connect, and a bare number in the log does not tell him whether his token, his credentials or a password is at fault. The Zoom plugin's Linux Video SDK session-join example, in the anthropics/knowledge-work-plugins repository, handles `onError(ZoomVideoSDKErrors errorCode, int detailErrorCode)` by printing both codes and then switching on five common errors:

- `ZoomVideoSDKErrors_Auth_Error`: authentication failed, check the JWT token.
- `ZoomVideoSDKErrors_Auth_Wrong_Key_or_Secret`: wrong SDK key or secret.
- `ZoomVideoSDKErrors_Session_Join_Failed`: failed to join the session.
- `ZoomVideoSDKErrors_Session_Need_Password`: the session requires a password.
- `ZoomVideoSDKErrors_Session_Password_Wrong`: wrong session password.

```cpp
printf("[ERROR] Error occurred: %d, Detail: %d\n", errorCode, detailErrorCode);
switch (errorCode) {
    case ZoomVideoSDKErrors_Auth_Error:
        printf("  Authentication failed - check JWT token\n");
        break;
    default:
        break;
}
```

The snippet shows one case; the other four follow the same shape. Any other error falls to `default`, leaving Kenji only the two printed codes.